**Q: Who approves actions when a Claude Code task runs at 3 a.m. and I'm asleep?**

Usually a classifier does. When a run of a Claude Code cloud scheduled task (formerly a routine, in research preview) starts a new session on Anthropic's cloud, the session begins in auto mode. In that mode, a classifier model allows or blocks actions that would otherwise wait for your approval, although some actions can still prompt you.

Auto mode can be unavailable, for example when your organization turned it off or the task's model doesn't support it. The run then keeps the permission mode it launched in. This describes new sessions on Anthropic's cloud; tasks in a self-hosted environment have separate guidance on permissions and tool approval.